The nested attributes under `items.resource` in `anthropic_beta_rbac_role_permissions`, a data source of the public beta Anthropic Terraform provider, each carry their own read-only identifier fields for what a role's permission applies to. `connector` has `connector_id`. `connector_scope` has `connector_id` and `scope`, and `connector_tool` has `connector_id` and `tool_name`. `organization` has `organization_id`, the UUID of the organization. `all_connectors` has no fields.